**One filtered query in place of a loop of MCP calls**

A single filtered request such as `search_tasks(project="X", assignee="me", limit=50)` is preferred, where possible, over calling `get_task(id)` once for every ID in a loop. That batching advice is one of two performance points for Claude Code plugins that use Model Context Protocol (MCP) servers. The other concerns connections: some servers stay unconnected at startup until a tool is first used, with pooling handled automatically. The mcp-integration skill in plugin-dev calls this on-demand behavior lazy loading.